**I want to unlink an app from Claude, but I'm nervous. Will that wipe my account with the app? And where do I even do it?**

Your account is safe: disconnecting a service from Claude doesn't delete your account with that service.

All of your connected services are listed in Claude's Connectors section. Select the service there, and you can either review its permissions or disconnect it. The "Disconnect" option is on the connector's page or in its three-dot menu, so check the menu if you don't see it on the page. If you're undecided, you can select the service and read through its permissions first without disconnecting anything.